A reviewer left two comments on Hamid's pull request: "rename this variable" and "I'm not sure this caching layer belongs here." An hour later the first thread is resolved with a new commit, while the second has only a reply and remains open. Hamid wonders why.

This matches the defaults of PR Steward, the agent that works on GitHub pull requests you open in repositories where it's on. For small review requests, such as a rename or an added test, it pushes the change and resolves the thread. For large or design-level requests, it replies, and it doesn't push or resolve the thread unless the reviewer says which change to make. If Hamid's reviewer names the specific change, that exception applies.

These defaults are instructions to Claude, so they describe PR Steward's aim.